An application started from within a sandbox but running wholly outside it, with the user never prompted, means that code-execution isolation is gone altogether. On macOS, Anthropic Sandbox Runtime (srt) reaches that state when `allowAppleEvents` is turned on, because any application can then be launched by a sandboxed command. The srt README limits the option to one case: a genuine need for sandboxed commands to open URLs or applications.